**`provider_config` with `type: "gcp"`**

Setting `type` to `"gcp"` in `provider_config` registers a Google Cloud Storage bucket through Create External Storage, a beta method of the Claude API that requires `anthropic-beta: efs-2026-10-01`. The object also takes `bucket_name`, `project_number` and `region`. `project_number` identifies the Google Cloud project that holds the bucket, and it expects the project number, not the project ID.

```json
{
  "provider_config": {
    "type": "gcp",
    "bucket_name": "acme-inference-data",
    "project_number": "123456789012",
    "region": "us-east5"
  }
}
```